**Claude Sonnet models: permitted fallbacks**

Claude Sonnet 5.6 has two permitted fallback models, `claude-sonnet-5-5` and `claude-sonnet-5`. Claude Sonnet 5.5 has one, `claude-sonnet-5`. A permitted fallback model is a model allowed to take over after the requested model refuses, either as an entry in the request's `fallbacks` list or as the target of a retry that redeems fallback credit. No Opus or Fable model appears in either Sonnet set.